**Okay, my scVI model finished training with the Bio-Research plugin's scvi-tools scripts. How do I get clusters and then compare expression across them?**

The last two steps of the skill's example workflow cover this. Clustering and visualization come first, run on the trained data file with a resolution of 0.8:

```bash
python scripts/cluster_embed.py results/adata_trained.h5ad results/ --resolution 0.8
```

That script computes neighbors, UMAP and Leiden clusters. Differential expression follows, and it takes the model path, the clustered data file and the CSV to write:

```bash
python scripts/differential_expression.py results/model results/adata_clustered.h5ad results/de.csv --groupby leiden
```

The option `--groupby leiden` groups the analysis by Leiden cluster. Note that the input file changes between the steps: clustering reads `results/adata_trained.h5ad`, while differential expression reads `results/adata_clustered.h5ad`. Both scripts belong to Anthropic's knowledge-work-plugins repository.